**A conversation at the whiteboard about `pause_turn`**

Two engineers are discussing a Python service that calls a custom Agent Skill, an uploaded folder of instructions and scripts, through the Claude Messages API.

**Junior:** The job stopped halfway, and `stop_reason` says `pause_turn`.

**Senior:** The API paused a long-running Skill operation. Some of them need several requests. Send the response back as it is and Claude continues its turn.

**Junior:** Our chat code joins the text blocks with `"\n".join(block.text for block in response1.content if block.type == "text")`. Can I reuse that?

**Senior:** That form is for an ordinary multi-turn follow-up. A paused turn gets the whole `response.content`. What the two share is that the earlier container ID goes along.

**Junior:** And if I forget the ID?

**Senior:** The request runs in a new container and you lose the files from earlier in the turn. Put it under `id`, in the same `container` object as `skills`:

```python
client = anthropic.Anthropic()
skills = [{"type": "custom",
           "skill_id": "skill_01AbCdEfGhIjKlMnOpQrStUv",
           "version": "latest"}]
tools = [{"type": "code_execution_20250825", "name": "code_execution"}]
messages = [{"role": "user", "content": "Generate and process a large sample dataset"}]
max_retries = 10

response = client.messages.create(
    model="claude-opus-5-6", max_tokens=4096,
    container={"skills": skills}, messages=messages, tools=tools,
)

for _ in range(max_retries):
    if response.stop_reason != "pause_turn":
        break
    messages.append({"role": "assistant", "content": response.content})
    response = client.messages.create(
        model="claude-opus-5-6", max_tokens=4096,
        container={"id": response.container.id, "skills": skills},
        messages=messages, tools=tools,
    )
```

**Junior:** So the Skills and the tool never change between passes.

**Senior:** Right. The loop exits at the first stop reason other than `pause_turn`, and `max_retries` caps it at 10 continuation requests.